**Fixing "Organization, role, or group not found" in the Compliance API**

A 404 `not_found_error` from the organization, role, or group endpoints of the Claude Compliance API is fixed with two checks. First, verify the path ID (`org_uuid`, `role_id`, or `group_id`) against the corresponding list endpoint. Second, reconcile the ID against recent organization, role, or group activities in the Activity Feed, the Compliance API's record of activity events. Both checks matter because roles and groups can be deleted and organizations can be unlinked from the parent tree.